**Q: For Claude Code mods, test files go inside `hooks/` with the code, right?**

No. The tests for a mod, a Claude Code plugin built on a hooks module, live in the mod's `tests/` folder. The link to `hooks/` is in the naming: a test file is named for what it covers, so `register.test.ts` matches `hooks/register.ts` and `git.test.ts` matches `hooks/git/`.

Each file holds its imports, the tier the mod loads in (for example `tier('builtin')`), and one `describe` titled with that same name. Anything several tests share goes under `tests/fixtures/`, one export per file. To run the `diff` mod's tests:

```
claude plugin test mods/diff
```